**Error format of the Claude Code routine fire endpoint**

The routine fire endpoint (`POST /v1/claude_code/routines/{routine_id}/fire`) is an experimental API that launches a run of a Claude Code routine, a saved configuration on Claude Code on the web. It reports failures in the standard Anthropic error envelope:

```json
{
  "type": "error",
  "error": {
    "type": "not_found_error",
    "message": "<string>"
  }
}
```

The outer `type` is `error`. The inner `type` names the kind of error, here `not_found_error` for a routine that does not exist, and `message` is a string. As with the rest of this experimental API, the shape might change.